For memory, a coding assistant can call `create_memory` or `delete_memory`; for annotation, `annotate_items` or `annotate_dashboard`; and for building or changing a dashboard, `create_dashboard` or `edit_dashboard`. These six tools are exposed by a single connector, the MCP server that Raindrop publishes on the Claude marketplace to bring a Raindrop org into the assistant.